**Hard robotics code, with human review already in place**

Warehouse robot path-planning code is difficult enough that its team runs Claude Sonnet 5.5 at `max` effort. Colleagues review every change, so the review rounds that the model starts after finishing are duplicate work. This system prompt text directs the thoroughness of `xhigh` or `max` toward the task itself:

```text
When the work the user asked for is done and its checks pass, stop and report. Don't start extra rounds of review or hardening on your own, and don't launch reviewer subagents unless the user asked for a review. If you think a deeper review is worth doing, say so at the end.
```

In testing on coding tasks at `max` effort, it stopped Claude Sonnet 5.5 from launching reviewer subagents and cut session cost by about a third, with no change in quality. The main agent's self-started review rounds become less frequent, but some still occur.